A smaller Claude model is not always the more efficient option. Anthropic said on July 24, 2026 that a higher-class model can sometimes be more efficient when turned down, and that the best possible performance comes from a higher-class model turned up. The control being adjusted in both cases, which shifts the balance among quality, speed and cost alongside the choice of model class, is effort level.